An organization standardized on AWS, Google or Microsoft infrastructure can still give Claude control of a desktop. On the AWS side, stable status covers Claude Platform on AWS and Amazon Bedrock, including bedrock-runtime. Claude Models on Google Cloud is stable whether Google managed or Anthropic managed, and so is Microsoft Foundry. The Claude API itself has the same status. In each case the feature is the computer use tool, whose accepted version depends on the model.